Mechanics at a chain of garages talk through engine faults with a diagnostic assistant built on the Claude API, and a stubborn fault can run to eighty turns. The developer's logs show each request body growing, since the client resends every earlier message, and all of it is uploaded, validated and tokenized again each time.

Message threads, a beta feature of the Messages API, target this pattern. The API keeps the conversation on the server for a short time, and later requests carry only the messages added since the last response. The first `POST /v1/messages` call adds `"thread": {"type": "create"}`, and each follow-up adds:

```json
"thread": {"type": "continue", "previous_message_id": "<previous response id>"}
```

Every request needs the beta header `message-threads-2026-08-12`. Storage is best-effort and brief, so the garage app still keeps its own full transcript for the times when the API can't continue.